**Who is Claude's Compliance API meant for, and what do they do with it?** *I joined a security team recently and saw it listed. We have one Claude Enterprise tenant and one separate Claude Console account.*

It is built for security, legal, and compliance teams. They use it to audit Claude activity, retrieve or delete content, and feed events into downstream tooling.

Your two accounts get different coverage. Claude Enterprise and Claude Console customers can both read their organization's Activity Feed, the record of activity events. The content endpoints, which cover chats, files, projects, project attachments, and sessions, serve Claude Enterprise data only. Expect activity events from the separate Console account, and activity events plus content from the Enterprise tenant.